**I tried thinking of `page` as a page number, like `page=2`, to get older eligibility list versions. Is that how it works?**

No, `page` is a cursor string and not a number you count up. With the Claude API's beta List Eligibility Lists endpoint (`GET /v1/user_profiles/eligibility_lists`), you omit `page` on the first request. The response includes a `next_page` field, and you send that value back as `page` to fetch the following set of versions.

Repeat with each new `next_page` value. When `next_page` comes back as `null`, there are no more results and you can stop. The `limit` parameter (1 to 1000, default 20) caps how many versions each page holds. Calling the endpoint requires that Anthropic has approved your platform for it.